**Will our per-team workspace design carry over to AWS or Google Cloud unchanged?**

*We isolate teams with Claude Platform workspaces: each team has its own workspace roles and API keys. I assume the identical plan works on Claude Platform on AWS?*

Don't assume that. A team-isolation design, such as engineering with developer access, data science with its own keys and support with limited access, rests on two mechanisms: workspace roles and API keys. Both work differently on Claude Platform on AWS, and also on Claude Models on Google Cloud (Anthropic managed).

Before laying out workspaces for either platform, learn how access works there and account for the differences in your plan, since the parts that depend on roles and keys are the ones affected.